CLAUDE.md files (instructions you write) and auto memory (notes Claude writes itself) are treated as context in Claude Code. Neither is enforced configuration. Wording therefore matters: the more specific and concise the instructions, the more consistently they are followed. Neither mechanism guarantees that an action is prevented. To block an action regardless of what Claude decides, use a PreToolUse hook instead.